Following a colleague's note that says "always type Bearer before the token," Farid opens Claude's **Add custom connector** dialog to add his analytics vendor's remote MCP (Model Context Protocol) server. His dialog looks different from the note: after choosing **API key** as the sign-in method, he sees a **Send as** choice for the header that carries the key.

The dialog has more than one form, and the note describes another one. Where **Send as** appears, choosing **Authorization: Bearer** makes Claude add the `Bearer ` scheme itself. Farid therefore selects that option and enters the key alone, with nothing in front of it.

His colleague's advice applies under **Request headers**, where Claude sends the value exactly as entered and `Bearer ` has to be part of the value. For Basic authentication in a dialog with **Send as**, the choice is **Authorization (no prefix)**.